An `http://` route in a Claude Enterprise MCP tunnel carries unencrypted traffic between the proxy and the Model Context Protocol (MCP) server. A route is the entry in the tunnel stack that points to a server's internal URL, which can be HTTP or HTTPS. The earlier stretch is protected regardless: TLS encrypts each request on its way from Anthropic to the proxy, `mcp-proxy`, which runs in the customer's network.